Tomasz administers laptops for a QA team. He locked Claude Code to a fixed list of MCP servers with `managed-mcp.json`, and the testers promptly lost browser access in their terminal sessions. He wants the fixed list to stay and the browser to come back.

The managed setting `allowClaudeInChromeWithManagedMcp` lets the built-in Claude in Chrome server run alongside the servers in `managed-mcp.json`. Tomasz adds it to the device's own managed settings, meaning the MDM plist, HKLM registry key or system `managed-settings.json` file that Claude Code selects on that machine:

```json
{
  "allowClaudeInChromeWithManagedMcp": true
}
```

The testers need Claude Code v2.1.282 or later. Tomasz also checks the denylist, `deniedMcpServers`. An entry there for `claude-in-chrome` blocks the server even while the setting is on, so any such entry has to go before the testers get Chrome back.